`client.beta.webhooks.unwrap()` is the Anthropic SDK method, in the beta namespace, for accepting a Claude Managed Agents webhook. It verifies the signature, rejects payloads more than about 5 minutes old, and returns the parsed event. Use it in place of hand-rolled verification, and pass the request headers through untouched. In Python with Flask, where `client` is `anthropic.Anthropic()`:

```python
event = client.beta.webhooks.unwrap(
    request.get_data(as_text=True),
    headers=dict(request.headers),
)
```